**Token reuse and revocation with workload authorization grants**

Tokens issued through workload authorization grants, a beta feature of self-hosted Claude Managed Agents, have two properties that affect how fast access ends. An issued token can keep working until its expiry, revoked or not. Your servers also reuse a session's token until it nears expiry, for an hour at most. During that period, the session can miss changes made at the authorization server, the server that issues tokens for the MCP server.